**Q: With `AsyncAnthropic`, do I write `await response.iter_lines()`? I figured every method on an async streaming response gets an `await`.**

Not the iterators. When you stream the HTTP body through `.with_streaming_response` on the async client of the Anthropic Python SDK, three rules apply. Open the context manager with `async with`. Loop over the `iter_` methods, meaning `.iter_bytes()`, `.iter_text()`, and `.iter_lines()`, with `async for`. Await the others: `.read()`, `.text()`, `.json()`, and `.parse()`.

```python
import asyncio
from anthropic import AsyncAnthropic

client = AsyncAnthropic()


async def main() -> None:
    async with client.messages.with_streaming_response.create(
        model="claude-opus-5-6",
        max_tokens=1024,
        messages=[{"role": "user", "content": "Hello, Claude"}],
    ) as response:
        async for line in response.iter_lines():
            print(line)


asyncio.run(main())
```

To read everything at once instead, write `await response.text()` inside the block.